Enabling strict tool use on the Claude API takes two edits to a tool definition. First, describe the tool's arguments with a JSON schema in `input_schema`. Second, add `"strict": true` as a top-level property, so that it is a sibling of `name`, `description` and `input_schema`. Once that flag is present, Claude's input for the tool follows the schema whenever the response's stop reason is `tool_use`.

```json
{
  "name": "get_weather",
  "description": "Get the current weather in a given location",
  "strict": true,
  "input_schema": {
    "type": "object",
    "properties": {"location": {"type": "string"}},
    "required": ["location"],
    "additionalProperties": false
  }
}
```